**Must every Java API call now specify a base URL?**

*A colleague said the new Claude Java SDK "requires a base URL on requests," and I'm picturing edits to hundreds of call sites. Is it that bad?*

It's much narrower. The requirement in the Claude API Java SDK release for API version `2026-10-21` concerns `HttpRequest` objects that you construct yourself with `HttpRequest.builder()`. A typical place is a test that feeds a handmade request to an interceptor. There, `build()` throws an `IllegalStateException` when no base URL is set.

Ordinary calls through the client aren't touched by this rule, since the requests that the SDK builds already had a base URL. Search your code for `HttpRequest.builder()`, and add something like `.baseUrl("https://api.anthropic.com")` to any builder chain that lacks it.